**Getting a first cursor for Drive sync**

Reading Google Drive's changes feed requires a cursor, a token marking the point in the modification log from which to read, and a client syncing for the first time has none stored. The Drive API v3 has a dedicated call that supplies this starting position. Its listed parameters, per the google-drive plugin's reference in the `anthropics/claude-tag-plugins` repository, are `driveId` and `supportsAllDrives`. The call is `GET /changes/startPageToken`, shown here with both parameters set:

```bash
curl -sS -H "Authorization: Bearer ${GOOGLE_ACCESS_TOKEN}" \
  "https://www.googleapis.com/drive/v3/changes/startPageToken?driveId=DRIVE_ID&supportsAllDrives=true"
```